A podcast producer hands an engineer two clips, one WAV and one MP3, to play into a Windows video session through a virtual microphone. The Zoom Video SDK's virtual mic takes uncompressed PCM audio, 16-bit signed, little-endian, mono, at exactly 32000 Hz, so both clips have to be converted first.

The "Send Raw Audio" example in the Zoom plugin of anthropics/knowledge-work-plugins does the conversion with FFmpeg. For the WAV file:

```cmd
ffmpeg -i input.wav -f s16le -ar 32000 -ac 1 output.pcm
```

The MP3 uses the same command with a different input:

```cmd
ffmpeg -i input.mp3 -f s16le -ar 32000 -ac 1 output.pcm
```

Each command writes raw PCM to `output.pcm`, which the example's `VirtualMic` class can be given through `SetAudioFile`.